Which price tier will a particular legal document fall into on Claude Haiku 5.5? The answer depends on whether the prompt is over 100,000 tokens, the length beyond which the model's higher long-prompt prices take effect. A character count gives only a rough conversion to tokens. The way Anthropic says to find out is token counting on the Claude API, used with the `claude-haiku-5-5` model.